Crosby is one of the companies featured in "The Claude Code guide for startups" (August 20, 2026). Its co-founder and CEO, Ryan Daniels, said: "Claude Code changed what it meant to be a lawyer at Crosby. The lawyers have the best product insights, because they are the users." According to the guide, Crosby brought Claude Code to its lawyers by connecting it to the tools and operating systems they were familiar with and worked in every day.